# Glossary of AWS-side terms for Claude Platform on AWS

Claude Platform on AWS is the Anthropic-operated Claude API, accessed through an AWS account. These terms come up when an AWS team sets it up.

**SigV4 service name.** AWS request signing identifies the service as `aws-external-anthropic`. A cURL call passes it through `--aws-sigv4`, whose value has the form `aws:amz:<region>:<service>`. The region in that value must match the one in the endpoint URL. If either part is wrong, the response is a generic signature rejection that does not say which part failed.

**Endpoint service name.** This string is used to create an interface VPC endpoint for AWS PrivateLink: `com.amazonaws.{region}.aws-external-anthropic`, for example `com.amazonaws.us-east-2.aws-external-anthropic`. The endpoint is created in the workspace's AWS region. Requests are addressed to a different string, the base URL hostname `aws-external-anthropic.{region}.api.aws`.

**Service principal.** The key policy of a customer-managed encryption key must grant access to `aws-external-anthropic.amazonaws.com`.

**CMEK (customer-managed encryption key).** Only AWS KMS keys are accepted, so Google Cloud KMS and Azure Key Vault keys cannot be registered. The key has to be single-region, and it has to share both the AWS account and the region of the workspace it is attached to.

**`UpdateComplianceSettings`.** This IAM action, held together with the Admin role, lets a person turn on the Compliance API in the Claude Console.

**Activity Feed and Safety Cases API.** Once the Compliance API is on, AWS credentials can read its Activity Feed and call the Safety Cases API. The Safety Cases API is in beta.